Which tunnel failed, when it failed, what the tunnel client's checks found, and what was logged: those are the questions to answer when a Claude Enterprise MCP tunnel stays broken after you apply the fix for its error. Identify the tunnel by its ID and its domain, note the failure time, run the tunnel client's `doctor` command and keep its output, and collect the log lines. Logs can hold sensitive data, so inspect them first. Everything then goes to your Anthropic account team.